Priya is building an internal portal that shows scan reports to her engineers. Her agent uses the Claude Agent SDK, and she is logging every streamed message because she can't tell which one holds the report, or whether her instructions loaded at all. Her instructions are an Agent Skill named `security-check`, defined in a `SKILL.md` file, and two messages answer her questions.

The output arrives at the end: a successful run finishes with a result message of subtype `success`, and its text carries what the skill produced. Against a small Express app with seeded issues, that text opened with a heading announcing four findings, most severe first, then described a SQL injection with a suggested fix. To confirm that the skill loaded, Priya checks the init message, whose `slash_commands` array includes the skill's name.